`agent=agent.id` and `agent={"type": "agent", "id": agent.id, "version": agent.version}` are two ways to reference an agent when creating a Claude Managed Agents session in the Python SDK. The first passes the ID alone, and the second is an object that also names the agent's version. Both depend on an agent that already exists, so `agents.create()` has to run before any session is created. Here `agent` and `environment` are objects returned by earlier create calls:

```python
session = client.beta.sessions.create(
    agent=agent.id,
    environment_id=environment.id,
    async_tools={"type": "enabled"},
)
```